A nurse who reviews suspicious billing knows claims well on screen, but he has no idea how they are stored. He expects to be told to come back once he has a technical answer.

The LOAD-CLAIMS guide of the fraud-detection skill in anthropics/healthcare tells Claude to "never dead-end" during source discovery, because users often don't know the technical shape of their own claims data. The opening question is: "Where do your adjudicated claims live — a database I can connect to, files you can drop somewhere, or a system name?" Every "I don't know" then gets another question that moves toward one of two things: a connection string or file path that Claude can sample, or the name of the person who can provide one. Claude is to keep going until about 100 rows are visible. Those rows reveal the column names or loops, so mapping can begin.